A graduate student searches for city contracts held by a particular organization and gets nothing back. She is about to write in her thesis that the group has never done business with New York City.

That sentence would go further than her evidence. She ran the search through Akil — New York City, a plugin that gives Claude read-only access to the city's public records, and its listing warns: "No results does not prove that no records exist." The listing names four things to check before drawing conclusions: source references, reporting periods, coverage, and result limits. For her thesis, that means looking at which source an answer rests on, what span of time it reports, what the records cover, and whether a limit on results applied. She can accurately report that her search returned nothing, along with those conditions.